The MCP Registry Working Group maintains the official catalog of Model Context Protocol (MCP) servers, but runtime-related aspects of the MCP protocol specification are outside its scope. Any such part of the specification is owned elsewhere, by the Core Maintainers and by other working groups. The Registry Working Group's own areas include the registry service, the registry API specification, and the `server.json` schema.